**A window titled "Some servers may need an update" just popped up in Claude Desktop. We're on Claude for Government, and a coworker got a notice with different wording. Are these two separate errors?**

They are two forms of one message, and that message is an advance warning. In Claude Desktop connected to Claude for Government, it can appear as a notice that reads "Claude may stop connecting to some older servers" or as a window titled **Some servers may need an update**. Whichever form your users report, IT administrators handle it the same way, by following Anthropic's guidance titled "Notice about older servers".